**Sending a local PDF to Claude from the shell**

*I've got a scanned PDF on my laptop and would love to pull the text out with a quick terminal command. Can Anthropic's `ant` CLI do that?*

Yes. Call `ant messages create` with a message that holds a `document` block with a base64 source, and set `data` to an `@` reference. In a structured flag like `--message`, `ant` replaces a string that starts with `@` with the file's contents, and base64-encodes binary files for you.

```sh
ant messages create --model claude-opus-5-6 --max-tokens 1024 \
  --message '{role: user, content: [
    {type: document, source: {type: base64, media_type: application/pdf, data: "@./scan.pdf"}},
    {type: text, text: "Extract the text from this scanned document."}
  ]}'
```

The `text` block after the document carries your instruction.